Bookkeeper Farah watched a colleague edit a Google Sheet side by side with Claude, but on her own computer no side panel appears. The live-editing pane for Google Docs, Sheets, and Slides has specific requirements: it works on Claude on the web in Chrome, and on Claude Desktop when the built-in browser is turned on. Farah can check whether she is using one of those setups. Either way she can reach the file, because every file Claude creates or edits shows up as a card in the chat. Selecting the card opens the file in the pane. Where the pane isn't available, she selects "Open in Google" on the card, and the file opens in her regular browser.